Claude Opus 5.6, identified by the model ID `claude-opus-5-6` on the Claude API, is Anthropic's model for long-running agentic coding and knowledge work. For most workloads it is the recommended place to begin. Developers typically put Claude Opus 5.6 to work in autonomous coding agents that run for several hours, refactoring at large scale, complex systems engineering, workflows that lean heavily on vision, and computer use.